**Linking output back to a Claude Code cloud session**

To build a link from some piece of output to the transcript of the Claude Code cloud session that produced it, you need that session's ID. Cloud sessions supply the ID automatically through the environment, under the name `CLAUDE_CODE_REMOTE_SESSION_ID`. A companion variable, `CLAUDE_CODE_REMOTE`, is set automatically to `true` in cloud sessions, and a hook or setup script can check it to detect whether it is running in one.